The Billing page of the Claude Console, at platform.claude.com/spending/billing, shows all credits together with their amount and expiry date. That includes the monthly API credits that Claude Max, Ultra, and Team plans grant to the Console organization linked to the plan.